**Q: Which Claude Code integrations run in the cloud, and which use the session I already have going?**

Cloud sessions and Claude Tag both start a new cloud session for the work. A cloud session runs the task in a fresh sandbox cloned from GitHub, and Claude Tag spawns a cloud session when someone mentions `@Claude` in a channel or thread.

Claude Code channels, a research preview feature, take the other route. A channel is an MCP server that delivers the event to the local session you already have open on your machine. A CI webhook, for example, lands where Claude already has your files open. The condition is that the session stays open, since events only arrive while it is.